Nine approvals is worse than doing the job by hand. That comparison explains why Claude, when it builds a new skill for a small business owner, is told not to place an approval gate (a pause for the owner's permission) on every step. Consequential and ambiguous steps get gates, and the rest run without asking. The guidance is found in `build-agent`, the skill in Anthropic's Small Business plugin that converts a repeated manual task into something the owner can trigger by name or schedule.